"Will my staff have to sign in for this to work?" asks Dmitri, who manages a car repair shop and has hired a freelancer to connect his booking system to Zoom chat. He also wants to know what the app's token can reach.

The answer depends on the API, as the Zoom Plugin's API Selection Guide lays out. The Zoom Team Chat API uses the OAuth `authorization_code` flow. It requires user login and consent, and the token it yields is scoped to that user's data only. The Zoom Chatbot API uses the `client_credentials` flow. It requires no user login, and its token is scoped to bot actions only. If booking messages should appear from a mechanic, that mechanic logs in and consents. If they come from a bot, nobody signs in.